The CRED team said in Anthropic's customer story that "Claude Code has empowered team members to independently drive projects end-to-end." Claude Code is Anthropic's command line tool for delegating coding tasks from the terminal. At the Indian fintech company, the team explained, the result was that initiatives previously lower on the priority list were being taken up and completed faster, speeding delivery of work that might have remained on hold.